**Reply to a colleague: can a hook that always allows replace our Compliance API export?**

You asked whether our Claude Enterprise organization could drop the Compliance API and collect everything through Inference hooks, the feature in which Anthropic calls our AI security server for an allow or deny verdict before inference.

Part of the idea works. Real-time transcript archival is a recognized use of Inference hooks: the server stores each transcript as it arrives and always returns `allow`, which makes it a push-based alternative to polling the Compliance API.

Before we treat the two as interchangeable, compare what each one gives us. With the Compliance API, we call Anthropic's API after the fact and retrieve six kinds of data for audit and export:

1. Activity
2. Chats
3. Files
4. Projects
5. Session transcripts
6. Users

The hook sees what is sent for a verdict, and verdicts apply only to governed requests (the inference requests behind a user's conversation or session) and covered files. System prompts and tool definitions are never included. Model calls made by some features that Anthropic runs for us, such as Code Review (research preview) on GitHub pull requests, aren't governed and aren't sent. File checks are in beta, look at files that members upload on claude.ai, and leave some uploads uncovered.

My suggestion is to follow the basic division of labor between the features. Inference hooks are the tool when a request has to be stopped before it reaches the model, and the Compliance API is the tool for auditing what occurred afterward. If we want transcripts pushed to us at the moment of use, we can add an archiving hook, and we keep pulling the six data types through the Compliance API when we need them for audit or export.